A redirect offered no way around domain restrictions. Suppose an agent fetched a permitted URL that redirected elsewhere: the destination URL also had to clear the organization's web fetch list from the Claude Console's Capabilities page and the agent's tool-level `allowed_domains` or `blocked_domains` list. This two-list requirement applied to direct and redirected URLs alike, and it took effect on October 20, 2026 for the `web_fetch` tool in Claude Managed Agents.